**Q: New to this. What do I need to have ready to use the fraud-detection skill from anthropics/healthcare?**

Three inputs. The first is the payer's claims, loaded into a file named `corpus.duckdb` that follows a canonical 6-table schema defined in the skill's `claims-schema.sql`. The skill treats this one as the priority, since nothing else matters without it, and getting it is step 1 of a run.

The second is the quarter, which selects the NCCI/PFS rule set that findings are cited against; `2026q3` is an example value. The third is the line of business, either `medicare` or `medicaid`.